Claude Opus 5.5, Claude Mythos 5.1 and Claude Fable 5.1 form the shortest model list that any platform has for per-message effort, the beta Messages API feature for changing effort mid-conversation with a `system` message. The platform with this three-model list is Amazon Bedrock. It should not be confused with Amazon Bedrock (`bedrock-runtime`), which is listed separately and has its own set of supported models.